Claude Opus 5.6 (`claude-opus-5-6`) is the first-choice destination for workloads leaving Claude Opus 4.5 (`claude-opus-4-5-20251101`), which is deprecated and retires on the Claude API on January 22, 2027. Claude Opus 5.6 comes with a data retention requirement. For an organization that can't meet that requirement, Anthropic names Claude Opus 5.5 (`claude-opus-5-5`) as the model to adopt instead.